The volunteer treasurer of a community rowing club has to send out an annual report. Some members will open it on a laptop and others on a phone, and he wonders whether he must sign in somewhere before he can produce anything.

FeatPaper, a plugin in the Claude marketplace, fits the job. According to its listing, it makes documents and reports as desktop and mobile PDFs and registers them on FeatPaper. Login matters for only one part of that. Creating documents and downloading files works without login, so the treasurer can make the report and download the PDFs without signing in. Registering uploads requires login. If he later wants the report registered on FeatPaper, he has to log in for that step.